**I always end up writing "this is really bad" in my escalations. How does the customer-escalation skill suggest measuring how bad an issue is?**

The customer-escalation skill in Anthropic's customer-support plugin advises quantifying business impact where possible, along six dimensions. Breadth asks how many customers or users are affected and whether the number is growing. Depth asks how severely they are hit: blocked or merely inconvenienced. Duration covers how long it has gone on and how long until it's critical. Revenue covers the ARR (annual recurring revenue) at risk and any pending deals affected. Reputation asks whether it could become public and whether a reference customer is involved. Contractual asks whether SLAs (service level agreements) are being breached or contractual obligations apply.